**Some of our Linux boxes are arm64, and a few use musl rather than glibc. Does the Claude Desktop on 3P offline installer cover those as SSH hosts?**

It does. For Linux hosts in SSH remote sessions, the offline installer for Claude Desktop on third-party (3P) includes both programs that Claude Desktop puts on a host, the remote server and the Claude Code engine, for x64 and arm64. Either C library works: the copies cover glibc and musl. An arm64 host on musl is therefore covered in the same way as an x64 host on glibc, and Claude Desktop uploads the programs over the SSH connection with no need for `downloads.claude.ai`. This coverage is for Linux hosts. macOS and Windows hosts get neither program from the offline installer.